**`200`, `202` and `401` in a tunnel test**

`200`, `202` and `401` are the codes with a known meaning when you verify a Claude Enterprise MCP tunnel. They appear in the `status` field of the `request completed` line logged by `mcp-proxy`, the stack's proxy. Either `200` or `202`, logged at the time of the request, shows a working tunnel. `401` is normal as long as it comes before sign-in. Any other code for the call, or the absence of a line, means you must find where the request failed.